An operations lead has noticed that Excel crashes or gets force-quit more often when her team uses Claude on their biggest files. She wants a maximum safe size to put in the team handbook.

No exact cutoff exists. Claude for M365 usage shows that sessions with larger files run longer and more often end with a step that never finished. An unfinished step is how Claude for M365 detects an Office crash, a force quit, or a reload. The risk rises steadily with file size, without a sharp threshold.

Her handbook can quote the directional bands as guides. Excel works well under 1 million total used cells across all sheets, and PowerPoint works well under 100 slides. Risk is highest over 5 million cells or at 200 slides or more.